An animal shelter's adoption-listing writer has Terraform that defines its workspace, CI service account, membership, GitHub issuer, and federation rule. A volunteer suggests letting the team's own GitHub workflow apply that file too.

The workflow can't. Those five are organization resources, and the workflow's rule has the `workspace:developer` scope, which reaches only resources inside the workspace. On the Claude API, an admin applies them at a terminal after `ant auth login --profile admin --scope org:admin`, and they use the Anthropic provider's default block with no alias.

A second, aliased provider block is required only when the same configuration also manages Managed Agents resources in a workspace that already exists. For Managed Agents resources in a workspace that Terraform creates, two separate configurations are used instead.